**Q: I'm fairly new to REST APIs. What do I actually put in the request when I create a Zoom user?**

The example code in the Zoom plugin for Claude (anthropics/knowledge-work-plugins) sends a POST to `https://api.zoom.us/v2/users` with a JSON body and two headers.

The body has an `action` field and a `user_info` object. Inside `user_info` are `email`, `type` (1 for Basic, 2 for Licensed), `first_name`, `last_name` and `password`. The headers are `Authorization`, holding the word Bearer and your OAuth access token, and `Content-Type: application/json`.

```javascript
const response = await axios.post(
  'https://api.zoom.us/v2/users',
  {
    action: 'create',
    user_info: {
      email: userInfo.email,
      type: userInfo.type || 1,  // 1=Basic, 2=Licensed
      first_name: userInfo.firstName,
      last_name: userInfo.lastName,
      password: userInfo.password
    }
  },
  {
    headers: {
      'Authorization': `Bearer ${accessToken}`,
      'Content-Type': 'application/json'
    }
  }
);
```